Most of the code in a film studio's scheduling assistant has nothing to do with scheduling. One module runs the tools Claude asks for and loops back with results, another saves every turn to a table, and a third coordinates several agents working on different shoot days.

That workload comes with the Messages API, where the developer writes the tool loop and manages the conversation history. Claude Managed Agents divides the work differently. Anthropic runs the tool loop and the multiagent orchestration, meaning the coordination of multiple agents, and sessions keep history and files for the developer. Moving the assistant to Claude Managed Agents hands those three chores to Claude Platform. Staying on the Messages API makes sense if the studio wants low-level control and accepts that the loop and the history remain its own code.